**My teammate swears she never moved her artifact to another folder. Is there a quick way to check in Claude's activity records whether it was her or somebody else?**

Look at `moved_by_owner` on the matching `claude_artifact_moved` activity in the Compliance API feed. The value is true when the person who moved the artifact was its owner, and false when someone else moved it. Fetch the moves with this request, then find the record whose `claude_artifact_id` matches her artifact:

```
GET /v1/compliance/activities?activity_types[]=claude_artifact_moved
```

The field is an optional boolean that can be null, so your code should test for an explicit false instead of reading a missing value as "someone else."